The developer experience team at a retailer has built several useful Claude Code skills and hooks. Sharing them means emailing a zip file with instructions on where to unpack it, and a dozen teams now hold slightly different copies. The team lead wants a proper way to get this work to everyone in the company.

Plugins and private marketplaces are the answer in Claude Code: they are how skills and hooks are distributed organization-wide. The lead can retire the zip file and distribute the team's skills and hooks by that route. Claude Academy's AI-native SDLC playbook reflects this in its rough rollout order for platform teams, where hooks and skills are set up first and plugins and private marketplaces come right after. Since his team already has hooks and skills, distribution is the next item.